**`LastMessage()` and compaction in the streaming Go tool runner**

`runner.LastMessage()` is where the Anthropic Go SDK's streaming tool runner, created with `NewToolRunnerStreaming()`, exposes the compaction message, the response that summarizes the conversation (beta `compact-2026-09-04`). Read it once the turn's events have been consumed. While that response is streaming, don't replace or append to `Params.Messages`, because the response is about to replace them. Doing so ends the stream with an error, and your messages are kept. Other params can still be changed at that time.

```go
for event, err := range runner.NextStreaming(ctx) {
	// Handle streaming events...
}
message := runner.LastMessage()
```